Variable details for ZVA, meaning Zoom Virtual Agent, come from `GET /virtual_agent/report/engagements/variables`, whose operation ID is `GetZVAengagementvariabledetails`, written in lowercase after "ZVA". Query details are fetched with `GET /virtual_agent/report/engagements/query_details`, named `GetZVAQueryDetails`. For the engagements themselves, the request is `GET /virtual_agent/report/engagements`, named `GetZVAEngagements`. The Zoom plugin for Claude files these three calls under the Report tag of the Zoom Virtual Agent API.